**Does a fresh workspace remove the Access Transparency delay?**

*If we migrate EFS traffic to a brand-new workspace, do we get complete access records from the first minute?*

Migration fixes one gap of two. In the organization carrying your Enterprise Frontier Safeguards (EFS) customers' traffic, Access Transparency (the Compliance API record of Anthropic personnel's access to your data) starts recording up to 2 hours after it turns on, and access in those hours might get no record. This holds even for a workspace created with EFS on, where Access Transparency is on before the first request.

What the move avoids is the lasting gap. In a workspace that already carries traffic, requests sent soon after Access Transparency turns on can stay uncovered for as long as they're kept.